AI agents that work with Google Analytics 4 (GA4) can draw on a set of 11 skills packaged as a single plugin in the Claude marketplace. Surendran B made the collection, which is marked as Anthropic verified. It appears among the marketplace's plugins under the name GA4 Skills.